A skill designed to be fast feels slow if the business owner has to explain their lead criteria again every time it runs. Anthropic's Small Business plugin avoids this by writing those criteria down once and having Claude consult them before putting any question to the owner. The place they are kept is `qualification.md`, a reference file of the speed-to-lead skill, published in the anthropics/knowledge-work-plugins repository on GitHub.